**A brand-new key is rejected**

Minutes after receiving a fresh credential from the group's head office, a developer at a regional newspaper calls Claude to log out a reporter and gets a 401. The value was pasted correctly and nobody has deleted it.

The Claude Enterprise Admin API's beta endpoint `POST /v1/organizations/users/{user_id}/sign_out` returns 401 in four cases: the key is missing, it is invalid, it has been deleted, or it was created for a parent organization and isn't bound to one organization. A key from head office fits the last case.

The fix is a key for the newspaper's own organization. A `write:members` key works only in the organization where it was created, so each linked organization needs its own, created by that organization's primary owner. A key that is accepted but lacks the `write:members` scope produces a different status, 403.